An Opus context window raised from 200k to 500k tokens made one customer's agent run more efficiently, by that customer's account. The customer added that the agent "actually uses fewer tokens overall." Anthropic included the quote in its announcement that the 1M-token context window was generally available for Claude Opus 4.6 and Claude Sonnet 4.6.